**Questions and Answers on the Tools of the Razorpay Plugin for Claude**

*How many tools does the Razorpay plugin list?*
Its Claude marketplace page lists 24 tools, spread across payments, orders, payment links, QR codes, refunds, settlements and payouts.

*Do the tool names share a pattern?*
All 24 names begin with `fetch_`.

*Which areas have the most tools?*
QR codes and settlements tie with five tools each, and refunds follow with four. These three groups account for 14 of the 24.

*What are the QR code tools?*
The plugin offers `fetch_qr_code` and `fetch_all_qr_codes`, along with `fetch_qr_codes_by_customer_id`, `fetch_qr_codes_by_payment_id` and `fetch_payments_for_qr_code`. Two of these names use `by` to mark an identifier, either a customer ID or a payment ID.

*What does the plugin provide for refunds?*
There are four refund tools. `fetch_refund` and `fetch_all_refunds` form the basic pair, and `fetch_multiple_refunds_for_payment` and `fetch_specific_refund_for_payment` both tie refunds to a payment in their names.

*Are instant settlements covered separately?*
They have tools of their own, `fetch_instant_settlement_with_id` and `fetch_all_instant_settlements`. These sit beside `fetch_settlement_with_id` and `fetch_all_settlements`. The settlement group is completed by `fetch_settlement_recon_details`.

*Where do the other ten tools fall?*
Payments and orders have three tools apiece, and payment links and payouts have two apiece.